Zoom User is one of the products covered by the granular OAuth scopes reference in the partner-built Zoom plugin for Claude (repository anthropics/knowledge-work-plugins). The reference, which maps Zoom API endpoints to scope strings, splits this product into three groups of endpoints. Divisions use scopes that begin with `division:`, Groups use scopes that begin with `group:`, and Users use scopes that begin with `user:`.